Where a Workload Identity Federation rule can be managed depends on the access it grants. Through the Claude API, a rule is limited to one of two workspace scopes, `workspace:inference` or `workspace:developer`. Anything else, for instance the `org:admin` scope that organization resources call for, has to be handled in the Claude Console. The rule setting that carries this value is `oauth_scope`, found on `anthropic_federation_rule` in Anthropic's Terraform provider.